A contributor wants to extend one of the Skills Cookbook notebooks in anthropics/claude-cookbooks with a new worked example and asks what a finished addition should contain.

The guide `skills/CLAUDE.md` lays out five steps for adding a new notebook section:

1. Follow the structure already used in `01_skills_introduction.ipynb`.
2. Include a setup cell with the imports and beta headers.
3. Show the API call, the response handling and the file download.
4. Add examples of error handling.
5. Update the checklist in `docs/skills_cookbook_plan.md`.

The beta headers that the guide requires for Skills are `code-execution-2025-08-25`, `files-api-2025-04-14` and `skills-2025-10-02`, passed per request through the `betas` parameter. The final step touches the `docs/` folder, which the cookbook uses for implementation tracking.